**Jared Sires on what the Sales plugin does for reps**

Jared Sires, who built the Claude Cowork Sales plugin for Anthropic's sales team, described its effect in terms of how sellers spend their time. "Our sales people can get back to having meaningful conversations instead of going to update all these different applications," he said in Anthropic's article of June 5, 2026. The plugin's skills come wired into tools the team uses: Salesforce, Intercom, Gong, Google Calendar, Gmail, Google Drive and BigQuery.